Halfway through a rollout at a vendor of Claude-based veterinary appointment software, an admin tries to save a setting and the change is rejected. A colleague looks for a control that she expected and can't find it. Neither knows whether they did something wrong.

The company serves Claude to its own customers and uses Enterprise Frontier Safeguards (EFS), which is in beta and available under its agreement with Anthropic. For companies in that position, Anthropic publishes an EFS troubleshooting guide for platforms. It covers three kinds of problem: refused changes, missing controls, and error codes. The rejected save belongs to the first kind and the absent control to the second. If an error code shows up later, the same guide is the place to look it up:

https://platform.claude.com/docs/en/manage-claude/enterprise-frontier-safeguards/platforms-troubleshooting